**Delivery channels for organization-provided MCP servers in Claude Code**

Administrators can push remote MCP servers to Claude Code users through several admin-controlled channels: a `managed-settings.json` file, an MDM profile or registry policy, a policy on a Claude apps gateway, or server-managed settings. Whichever channel the organization uses, the servers are listed under the same key, `managedMcpServers`. Users on Claude Code v2.1.259 or later then get those servers in addition to the ones they configured themselves, and older clients skip the key.